Neither a repository's `.claude/settings.json` nor your personal `.claude/settings.local.json` can switch Claude Code's screen-reader mode on or off. If you added the option to one of those files and the output looks unchanged, move it to `~/.claude/settings.json`, to your organization's managed settings, or to a file you supply through `--settings`. Those are the three kinds of location where the `axScreenReader` key takes effect; at project and local level Claude Code disregards it.